To get Anthropic's desktop app onto an Ubuntu or Debian machine, x64 or arm64, the system's apt package manager needs Anthropic's apt repository added first. With the repository in place, one command does the installation:

```
sudo apt install claude-desktop
```

This is the setup procedure Anthropic gave on June 30, 2026, when it announced the Linux beta of Claude Desktop.